Resending on error is a common habit with HTTP calls, and it is dangerous when renewing a customer's OAuth tokens on Claude Platform. Some retries end that customer's connection, and some failures mean every customer's refreshes should pause. A plain `refresh_token` grant to `auth.claude.com` with no failure handling covers neither case. Read Anthropic's guidance and its full refresh sample, which handles these failures, before retrying a failed refresh in Linked billing (beta).